**How to set and manage SlickTrip alerts in Claude**

SlickTrip, a travel plugin in the Claude marketplace, can track prices and seats on a user's behalf. These steps cover the life of an alert.

**1. Choose what to track.** An alert can follow any of these:
- a specific fare;
- a hotel stay;
- a seat, or a row with two seats together;
- a bucket list for a route or a place, which pairs flexible dates with a price the user is willing to pay.

**2. Leave it running.** After the alert is set, SlickTrip keeps checking on its own.

**3. Wait for a message.** SlickTrip sends an email or a text when the tracked price drops or the tracked seat opens.

**4. Review and adjust.** At any time, the user can ask what is being tracked. An existing alert can have its price bar or its notification channel changed, and an alert that is no longer wanted can be stopped. A trip can also be shared as a link.

The plugin's tool list includes five tools with "watch" in their names: `check_my_watches`, `watch_list`, `watch_details`, `watch_change` and `watch_stop`. The same list contains `explore_destinations`, `find_places` and `recent_deals`.